Diego, a contractor upgrading a hospital scheduling module, notices that it compiles only because of a parent build file and a few shared headers that sit two folders up. He worries that an analysis of his module alone will never see them.

His worry is correct. In the code-modernization plugin for Claude Code, the map and the delta catalog only see what is under `legacy/$system`, the folder that holds or links to the legacy code. Anything outside it is a dependency they will silently miss.

Check 6 of the plugin's modernize-preflight command handles this by listing outbound dependencies: things inside `legacy/$system` that depend on source code outside it. These include project or module references, shared includes, and a parent build file. When the check finds that Diego's folder is a slice of a larger repository, his parent build file and shared headers appear in that list.